An immunologist likes several designed binders from a practice run but worries that they might also stick to the target's nearest relative in the human body. She wants a sequence to screen them against.

In the Binder Gauntlet sample, part of Anthropic's life-sciences repository, that relative is human PD-L2, UniProt accession Q9BQ51. It is the closest paralogue (related gene in the same species) of the sample's target, PD-L1. The script `fetch-sample.sh` saves its sequence as `controls/Q9BQ51.fasta`. The IgV domain of PD-L2 is the counter-target for a selectivity screen, meaning the protein that a selective design should avoid. She chooses the domain boundaries from the UniProt annotation. This step is optional: it belongs to the gauntlet's specificity check, labelled A6, and applies only if she wants a selectivity screen.